A data analyst runs a script that should talk to one company's servers and nothing else on the internet. She would also like one of those servers to be reachable on a single port only.

Network configuration in Anthropic Sandbox Runtime (srt) uses an allow-only pattern: all network access is denied by default, so she lists only what the script needs. The setting `network.allowedDomains` is an array of allowed domains that supports wildcards like `*.example.com`, and an empty array means no network access. An optional `:port` suffix restricts an entry to that destination port, while entries without a port match any port.

```json
{
  "network": {
    "allowedDomains": ["api.example.com:443", "*.example.com:8443"],
    "deniedDomains": []
  }
}
```

The first entry allows `api.example.com` on port 443, and the second allows hosts matching the wildcard on port 8443.